An empty result from a member lookup by email does not always finish an offboarding in Claude Enterprise. In the Python SDK, `client.organization.users.list(email="departing@example.com")` finds no member for someone who had not yet joined the organization. For that case the Admin API workflow switches from members to invites: list them, then withdraw the one for this person whose state is `pending`.